Amara is a backend developer who works only from the keyboard and sometimes with a screen reader. In Claude Code she wants to select some text on screen, follow a link, and leave a comment when she answers a request for permission.

Claude Code 2.1.348 added keys for each of these. In fullscreen mode, pressing `Shift+Left` at an empty prompt shows a cursor to select from. `Ctrl+]` opens the link under that cursor.

The same release gave permission prompts a note field in screen reader mode. The order matters: Amara selects an option first, then presses Tab to reach the field.

The two features belong to different modes. The selection and link keys apply in fullscreen mode, and the note field on permission prompts applies in screen reader mode.